**Separate create and update calls for plugin access?**

*I'm scripting who can use our organization-owned plugins in Claude Enterprise. Do I check whether a setting exists before writing it? And which values are allowed?*

One call covers both cases. In the Plugins API, `POST /v1/organizations/plugins/{plugin_id}/installation_settings/{target}` creates the target's setting or changes the value it holds, then returns the setting. The target is `organization` or a group's `rbac_group_` ID, and the key needs `write:plugins`.

The body has a single field, `installation_preference`, and you must supply it:

```json
{ "installation_preference": "auto_install" }
```

The accepted values are `required`, `auto_install`, `available` and `not_available`. If you send the value that the target already holds, nothing changes.